**The new pane hasn't appeared in an open session**

Rafael, a site reliability engineer, has Claude Code running in one terminal tab, deep in an incident write-up. In a second tab he installs a mod, a plugin that changes how Claude Code looks and behaves:

```
claude plugin install token-chart@your-org
```

Here `token-chart` is the plugin's name and `your-org` is its marketplace. He switches back to the first tab and sees nothing new.

The open session still has to load the mod. When a mod is installed from the shell while a Claude Code session is open, the step that loads it is a command typed in that session:

```
/reload-plugins
```

The same applies after updating a mod from the shell: Rafael runs `/reload-plugins` in the open session to load the updated mod.